**Three AWS routes to Claude compared: what the tool runner supports on each**

Claude can be reached through three offerings with AWS or Amazon in the name, and they differ in tool runner support. The tool runner is an SDK helper that runs a developer's tools when Claude calls them, manages the request/response cycle and keeps conversation state.

| Platform | Messages API | Managed Agents |
| --- | --- | --- |
| Claude Platform on AWS | Beta, all models | Beta, all models |
| Amazon Bedrock | Beta, all models | Not listed |
| Amazon Bedrock (bedrock-runtime) | Beta, all models | Not listed |

The first row stands apart. Claude Platform on AWS has tool runner support for two APIs, while both Bedrock variants have it for the Messages API alone. Outside AWS, only one other platform has the Managed Agents entry: the Claude API. Those two platforms, the Claude API and Claude Platform on AWS, make up the full list for Managed Agents.

The two columns also describe different jobs. With the Messages API, the tool runner drives the agentic loop, the repeated cycle of request, tool call and tool result. With Managed Agents, that loop belongs to the session. The SDK helper there is a session tool runner, and its work is limited to executing your tools when the session issues a custom tool call.

No cell in the table reads anything other than beta where support exists. Moving from Bedrock to Claude Platform on AWS adds an API, but it does not change the status, and neither does picking another Claude model. The tool runner is in beta on every model, platform and API that supports it.